Upgrading a classic project, the claude.ai project type that bundles chats, moves most of the owner's cloud sessions in it to the new project. Calling the Compliance API's Delete project on that new project can delete some of those sessions. The chat tied to a deleted session stays, and Get chat messages keeps returning its messages. However, the chat can stop taking new messages and can lose content that only its session held. A Claude Enterprise organization removes it with Delete chat.